**When a person cuts into an automated turn**

Hana's release tool uses the TypeScript Agent SDK to send automated prompts such as "check the build log", each marked `isSynthetic: true` and given a `uuid`. An engineer sometimes types a question while that work runs, and Hana needs to know whose message the output belongs to.

Claude Code reports this in `user_message_uuid`, the echoed `uuid` of the message a turn is answering. A turn begun by a synthetic message answers that message at first. If Claude Code picks up a regular message (one without `isSynthetic: true`) between tool calls, the turn answers the picked-up message from that point on. Hana should therefore expect the value to change during a turn.

Her SDK version matters. Echoing a synthetic message's `uuid` requires Agent SDK v0.3.265 or later, and earlier versions echo nothing on synthetic turns.